**Which tools cover indexes and sectors in Aiera's data?**

For available indexes, index constituents, or sectors and subsectors, a Claude marketplace plugin offers one tool apiece. Available indexes correspond to `get_available_indexes`, the constituents of an index correspond to `get_index_constituents`, and sectors with their subsectors correspond to `get_sectors_and_subsectors`. All three names start with `get_`, and they belong to the Aiera plugin, which gives access to Aiera's financial data APIs.